`REPL` is the built-in Claude Code tool that executes JavaScript. The code it runs is the JavaScript that Claude writes in Code Mode, and the tool is present only while Code Mode is on. That JavaScript can contain tool calls, which Claude Code puts through permission checks. The name `REPL` is the exact string to use in permission rules, subagent tool lists, and hook matchers.